**The JSON-by-forced-tool trick on a model that refuses it**

An extraction pipeline may define a tool purely so that forcing it yields JSON in a set layout. On Claude models without forced tool use, that approach ends in a 400 reading `tool_choice: type "tool" and "any" are not supported for this model.` Since the real goal is a response in a fixed JSON shape, the Claude API feature that fits is structured outputs, with `tool_choice` left at `auto`, a value these models accept.